The engineering lead at a startup making invoice-parsing software copies the list of organization members out of the browser by hand each month. She would like to get it from a terminal.

`ant`, the Claude API's command-line tool, has organization commands for the Admin API. This one lists the members:

```bash
ant organization:users list
```

Two conditions apply. Managing an organization requires the latest version of `ant`, so she updates first. Signing in with the `org:admin` scope, which the `--admin` flag of `ant auth login` adds, requires that she hold the admin role.

The reach of this sign-in is wider than what she is used to. An ordinary `ant` sign-in works within a single workspace, whereas an admin sign-in is able to change things across the whole organization.